Install as app, the feature that installs a Claude artifact as a desktop app, is rolling out in beta on six plans: Free, Pro, Max, Ultra, Team, and Enterprise. It also has a minimum software version. Claude for Mac and Claude for Windows must be at version 6.28899.0 or later. Linux uses a different number, and there the requirement is version 18.19841.1 or later.